**Q: If I split my plugin's commands across several top-level folders, I list each folder in the manifest, correct?**

Correct. In a Claude Code plugin, a categorized command structure (multiple directories for different command types) is configured through the `commands` array in the manifest, `plugin.json`. The component-patterns reference in the plugin-structure skill of Anthropic's plugin-dev plugin shows this configuration:

```json
{
  "commands": [
    "./commands",
    "./admin-commands",
    "./workflow-commands"
  ]
}
```

Each entry is the path of one directory, and the example includes `./commands` itself along with the two additional folders. In that layout, `commands/` contains core commands, `admin-commands/` contains administrative ones, and `workflow-commands/` contains workflow automation. A flat structure, with everything in a single `commands/` directory, needs no configuration.